**From your organization**, on the **Plugins** page of Claude Desktop on 3P, is where a remote managed MCP server can appear if it has never connected. A managed server is one that an administrator deployed, and one reason it may not have connected yet is that it needs a sign-in. If the server isn't listed there, look under **Plugins > Your plugins > Show all**.